**No checked exceptions in the Anthropic Java SDK: oversight?**

*I was taught that anything doing network I/O should throw checked exceptions, so the compiler forces you to handle failures. The Anthropic Java SDK doesn't. Why not?*

That's a design decision. The SDK's stated rationale is that checked exceptions are widely seen as a mistake in Java, and that Kotlin left them out for that reason. It names four drawbacks:

- Handling them is verbose.
- They push error handling to the wrong level of abstraction, into code that can do nothing about the error.
- Propagating them is tedious, a consequence of the function coloring problem.
- They fit badly with lambdas, which again comes down to function coloring.

For those four reasons, the Anthropic Java SDK does without checked exceptions.